**Fields of `auto_raise`**

`auto_raise` is the read-only record of an automatic raise on a spend limit in the Claude API's spend limit increase request response, or `null` if there is none. Only a Claude Enterprise member's per-user limit can have one.

```json
{
  "expires_at": "2019-12-27T18:11:19.117Z",
  "reverts_to": {"amount": "50000", "type": "amount"},
  "spend_limit_increase_request_id": "spend_limit_increase_request_id"
}
```

Anthropic reverts the limit some time after `expires_at`. Setting a different amount before the revert ends the raise for good, so the field becomes `null` and no revert happens.